**Q: I cloned anthropics/cwc-workshops and there's a `/cwc-setup` command under `agent-battle`. What is it for?**

`/cwc-setup` is a Claude Code command, defined in `agent-battle/.claude/commands/cwc-setup.md`, that prepares the stack for Agent Battle. Agent Battle is a 45-minute workshop demo on Claude Managed Agents in which a cloud agent drives a local Minecraft bot over MCP. The stack that the command sets up has four parts: the dependencies, the Minecraft server, the bot and the relay.

The command's instructions give Claude one job, which is to take a participant from a fresh clone to `▸ ready` without any manual debugging on the participant's part. They also tell Claude to adapt as it goes, since "every machine is a little different."